**Q: I figured "Fable 5" was shorthand for whatever the latest Fable 5.x is, so `claude-fable-5` would get me the newest one. Right?**

No. `claude-fable-5` names Claude Fable 5, a specific older version, and `claude-mythos-5` likewise names the older Claude Mythos 5. Both are still served, so code that sends those IDs to the Claude API keeps working, but neither one is the current release. If you are beginning something new, the preferred ID is `claude-fable-5-2` (Claude Fable 5.2), whether you had Fable 5 or Mythos 5 in mind. The shorthand that does point to Fable 5.2 is the bare word "fable", with no number after it.